**Finishing setup with the version members already have**

Suppose a content scan blocks the version you planned to serve, no other stored version holds the content you want, the plugin is unpinned, and the scan does not withhold its served version. Complete the release pipeline's setup with that served version, and send the new files afterward through the steps for each new build. This is the second of three ordered cases in Plugins API pipeline setup. A stored version with the wanted content ranks above it, and uploading a new version during setup ranks last.